`design-playground.md`, `data-explorer.md` and `concept-map.md` are three of the templates in the `playground` skill of Anthropic's claude-plugins-official repository, which builds interactive HTML explorers. The first is for visual design decisions: components, layouts, spacing, color and typography. The second is for data and query building, covering SQL, APIs, pipelines and regex. The third is for learning and exploration, including concept maps, knowledge gaps and scope mapping.